**Q: I already have a Developer API key for Claude Platform. I can use that to fire a Claude Code routine, right?**

No. The experimental routine fire endpoint, `POST /v1/claude_code/routines/{routine_id}/fire`, doesn't use Claude Platform credentials such as an access token or Developer API key. It takes a per-routine token that you create in the Claude Code web UI at claude.ai/code/routines. That token starts with `sk-ant-oat01-` and is sent as `Authorization: Bearer <token>`.

The scopes differ too. Claude Platform credentials cover a workspace or organization. A routine token covers one routine (a saved prompt, repository and connector setup in Claude Code on the web) and grants no read access. Token semantics might change while the API is experimental.